**Q: Is `created_by` on a memory version just a name string? I want to show who changed a memory.**

It's an object. A memory version in the Claude API's beta memory stores records one change to a memory and who made it, and in Anthropic's example response for Retrieve a Memory Version the `created_by` field looks like this:

```json
"created_by": {
  "session_id": "x",
  "type": "session_actor"
}
```

The `redacted_by` field has the same shape in that example: an actor object holding a `session_id` and a `type` of `"session_actor"`. The `"x"` is a placeholder value. Parse both fields as nested objects, and read `session_id` from them if you want to display the session involved.